**Cyber Verification Program and Legacy ZDR**

The Cyber Verification Program has its own rules for legacy zero data retention (Legacy ZDR). As a result, an organization that is eligible to use Claude Opus 5.6 under Legacy ZDR might find that its eligibility does not extend to requests made under the program. Such an organization should read the program's Legacy ZDR rules before treating those Claude Opus 5.6 requests as covered.